**Cmd+Return (Ctrl+Enter) for saving comment edits in Claude Slides and Claude Design**

Cmd+Return on a Mac, or Ctrl+Enter on Windows, saves an edit to a comment you have already posted on a deck or a design. Return alone (the key labeled Enter on Windows keyboards) doesn't save an edit. This differs from posting a new comment or a reply, where either Return or Cmd+Return (Enter or Ctrl+Enter on Windows) works.